**Q: Our gateway normalizes error messages, and we'd like to keep that. How do we still tell Claude Code that the provider refused a thinking signature?**

You have two options. One is to forward the upstream provider's error bodies unmodified. The other is to keep rewriting them but include this token in the rewritten message whenever the upstream rejects a thinking signature:

```
capability_rejected: thinking_signature
```

With either approach, Claude Code recognizes the rejection and sends a single retry with the earlier thinking blocks removed. If your LLM gateway does neither, Claude Code sees a `400` or `422` that it can't identify. It can then spend two retries on the request, one with the same body and one without the earlier `thinking` or `redacted_thinking` blocks.